# How to Write and Test Runbook Steps with the `/runbook` Skill

The `/runbook` skill in Anthropic's Operations plugin (repository anthropics/knowledge-work-plugins) produces operational runbooks, which are step-by-step procedures for recurring tasks. Its template and its three tips together describe how each step should be written and checked.

**Use the step format.** Every step in the Procedure section has a number and a name, and it carries three parts:

````markdown
#### Step 1: [Name]
```
[Exact command, action, or instruction]
```
**Expected result:** [What should happen]
**If it fails:** [What to do]
````

**Fill the instruction with exact detail.** The skill's first tip is to be "painfully specific." An instruction such as "Run the script" does not count as a step. The skill's own example of a real step is "Run `python sync.py --prod --dry-run` from the ops server", which gives the file, the flags and the place to run it.

**State what success looks like.** The "Expected result" line says what should happen once the instruction has been carried out.

**Write down the failure modes.** The second tip asks the author to cover what can go wrong at each step and what to do about it. The "If it fails" line gives every step a place for that response.

**Test the draft on a newcomer.** The third tip is to hand the runbook to someone unfamiliar with the process and have that person follow it. Wherever the tester gets stuck, the author fixes the runbook.